A technical writer maintains a documentation project with Claude Code. He wants a safeguard against a risky deletion command, but he doesn't program and is wary of breaking a complicated configuration file.

The hookify plugin, from Anthropic's claude-plugins-official repository, lets him create hooks without editing complex `hooks.json` files. Each rule is a lightweight markdown file. Its YAML frontmatter, the block of settings between two `---` lines at the top, defines the pattern to watch for. The body below it is the message shown when the pattern matches:

```markdown
---
name: block-dangerous-rm
enabled: true
event: bash
pattern: rm\s+-rf
action: block
---

⚠️ **Dangerous rm command detected!**
```

No coding is required. He can simply describe the behavior to the `/hookify` command in plain words, and hookify writes a file of this kind for him.